**Blocking or gating artifact reads and updates in Claude Code**

To stop Claude Code's Artifact tool from reading or updating artifacts, or to make it ask first, the permission rule has to target the right thing. Since the September 10, 2026 release, version 2.1.268, a bare `WebFetch` entry among the deny or ask rules no longer had any effect on those reads and updates. A domain-scoped rule was named as one option:

```
WebFetch(domain:claude.ai)
```

The other option was an `Artifact` rule.